`'NoneType' object has no attribute 'group'` shows up in the logs of a ski resort's lift-pass help desk. The developer's parser assumes the label tag is always in Claude's reply, and it calls `.group(1)` on a search that found nothing.

Anthropic's ticket classification example for the Claude API guards both extractions. Its prompt to `claude-haiku-5-5` asks for a one-sentence summary in `<summary>` tags and a category in `<intent>` tags. When either tag is absent from the reply text, the Python code assigns an empty string rather than failing. The function still returns its two values, and the resort's calling code can test for an empty `intent`.

```python
# summary_and_intent is the text of the reply's first text block
summary_match = re.search(
    r"<summary>(.*?)</summary>", summary_and_intent, re.DOTALL
)
summary = summary_match.group(1).strip() if summary_match else ""

intent_match = re.search(r"<intent>(.*?)</intent>", summary_and_intent, re.DOTALL)
intent = intent_match.group(1).strip() if intent_match else ""
```